**Q: Did entries in the Claude 4 Invite Contest reset every day, and was there any ceiling on how many you could pile up?**

Entries did not reset. They accumulated across the entire 10-day duration of the Claude 4 Invite Contest, so a referral earned early on stayed in your total. The ceiling was 100 entries.

An entry came from each unique new user who signed up for Claude with your referral link and sent at least one message. The more of these successful referrals you had, the better your chance of winning four months of the Max plan. Winners were chosen at random, though, so a large number of entries improved the odds without guaranteeing a prize.